Under each reply from a board game publisher's rules helper, the developer wants a small caption showing which rulebook entry was used. The current workaround matches keywords in Claude's answer against entry titles, and it often guesses wrong.

Claude can report the entry itself. A prompt that already carries knowledge base entries (retrieval grounding) can also fix the response format, with one tag reserved for the entry used:

```text
Respond in this format:

<response>
  <kb_entry>Knowledge base entry used</kb_entry>
  <answer>Your response</answer>
</response>
```

Anthropic's IT support example pairs this format with entries on password resets and VPN access. Its sample reply to a working-from-home question puts "2: Connect to VPN", the entry's ID and title, in `<kb_entry>` and builds the answer from that entry's steps. The rules helper can display `<kb_entry>` as its caption.